`block-destructive-ops` is an example rule in the README of Anthropic's hookify plugin. It triggers on Bash tool commands, looks for any of four alternatives in its regex, and blocks the operation, so Claude is not allowed to execute matching commands.

```markdown
---
name: block-destructive-ops
enabled: true
event: bash
pattern: rm\s+-rf|dd\s+if=|mkfs|format
action: block
---

🛑 **Destructive operation detected!**

This command can cause data loss. Operation blocked for safety.
Please verify the exact path and use a safer approach.
```